**Q: Can I leave Claude Code's auto-updater on inside the Agent Proxy container so it stays current?**

No. When you run the self-hosted Agent Proxy (public beta) in a Kubernetes pod, Claude Code auto-update has to be off. You have two ways to turn it off:

* In the image's settings file for the proxy's user
* With the `DISABLE_AUTOUPDATER` variable in the container's environment

The example Dockerfile takes the second route with one line:

```dockerfile
ENV DISABLE_AUTOUPDATER=1
```

Either method meets the requirement. The Claude Code version that you put in the image must be v2.1.352 or later.